# Reviewer's briefing: MCP-app widget changes

These checks come from the `build-mcp-app` skill in Anthropic's `mcp-server-dev` plugin. They apply to widgets, the in-chat UI that hosts like Claude Desktop and claude.ai run in a sandboxed iframe.

**Bundle insertion.** The minified `@modelcontextprotocol/ext-apps` browser bundle is spliced into the widget HTML at a placeholder comment. Confirm that the second argument is a function:

```ts
const widgetHtml = readFileSync("./widgets/widget.html", "utf8")
  .replace("/*__EXT_APPS_BUNDLE__*/", () => bundle);
```

A bare string is wrong here, since `String.replace` interprets `$…` sequences in string replacements and the bundle is full of them.

**Links.** Flag any `window.open()` call or unhandled `<a target="_blank">`. Without `allow-popups` in the sandbox, both do nothing. The host opens links on the widget's behalf through `app.openLink`:

```js
el.addEventListener("click", (e) => {
  e.preventDefault();
  app.openLink({ url: el.href });
});
```

**Appearance.** The iframe sits within the host's card chrome, so the background should be transparent, `<meta name="color-scheme" content="light dark" />` should be present, and colors should come from host tokens like `--color-text-primary`, `--color-text-secondary` and `--color-border-default`. This keeps the widget blended in across themes and hosts.

**Testing the change.** Restarting the server may not show new edits, because UI resources are cached by the host. Fully quit it (⌘Q or Alt+F4) and relaunch. To look for errors in Claude Desktop, open View → Toggle Developer Tools and change the Console tab's top-left context dropdown from "top" to the widget's iframe. Import errors, uncaught exceptions and Content Security Policy violations are reported in that context, so a quiet main console does not show that the widget is healthy.